**Q: How do I disable left arrow opening agent view in Claude Code? And will that make the key fully inert on an empty prompt?**

Put this in `~/.claude.json` (Claude Code ignores the key in `settings.json`):

```json
{
  "leftArrowOpensAgents": false
}
```

The default is `true`, under which `←` on an empty prompt backgrounds a session you started in the terminal and opens agent view. Setting `false` turns that shortcut off.

It does not make the key inert everywhere. In a session that you attached to from agent view, pressing `←` on an empty prompt still detaches, even with `leftArrowOpensAgents` set to `false`. The same setting shows up in `/config` as **← opens agents** when agent view is available.